Developer-written cases come third in the `/claude-api build-eval` list of input sources for a Claude app eval, behind production logs and bug reports. The workflow asks for five to ten examples off the top of the developer's head. Such examples usually lean toward what is salient to that person and away from what is frequent in real use, so they are treated as a seed for the input set and never as the whole of it.